**Revealing a declared tool later in the conversation**

Making `get_forecast` available only after some turns of a Claude API conversation takes two steps, shown in Python. Declare it up front as hidden, then append a system message naming it:

```python
tools = [
    {"name": "get_forecast", "description": "Get 5-day forecast",
     "input_schema": {"type": "object", "properties": {"city": {"type": "string"}}},
     "defer_loading": True},
]

{"role": "system", "content": [
    {"type": "tool_addition", "tool": {"type": "tool_reference", "name": "get_forecast"}},
]}
```

A name absent from `tools[]` cannot be referenced. Either beta header works (`mid-conversation-tool-changes-2026-07-01` or `inline-tools-2026-09-15`) on supported models, which include Claude Sonnet 5.6 and exclude Claude Sonnet 5. This is a `tool_addition` by reference.